**Getting Claude's streamed text from server to client in production**

In a production chat application, Claude streams its reply to the application's server, and the user is looking at a separate client. For the text to show up live, the server has to relay every chunk the moment it arrives instead of holding it until the reply is done. The server also remains the place where the full conversation history is kept. The relay to the client is typically built on WebSockets or Server-Sent Events.